"Blank means off," reads a comment in a solar installer's crew-management tool, written in C#. The tool reads Claude's settings for each crew's Slack channel and paints any empty value gray, as if Claude were disabled there.

That comment misreads Get Slack Channel in the Claude Tag API, a beta available only to Claude Enterprise organizations. When the request omits `include_inherited`, the response contains stored values only. A setting that the channel inherits therefore appears as `null` in the JSON, so `null` in `enabled` is no evidence that Claude is off.

The parameter's spelling depends on the SDK: `IncludeInherited` in C# and Go, `includeInherited` in Java and PHP.

The tool should label a `null` from a stored-values read as possibly inherited. To learn whether Claude is on for a crew, it needs to read what applies in the channel.